"Nothing is being destroyed, so it's safe," says a teammate at a knitting-pattern marketplace, looking at a Terraform plan that adds 42 resources and changes one. It's their first apply of `customer-bucket-setup-gcs.tf`, the Claude Console file that creates a Google Cloud Storage bucket for customer-owned storage, part of Enterprise Frontier Safeguards (beta) on Claude Platform.

Zero deletions isn't enough. On a first apply, the `Enter a value:` prompt gets `yes` for exactly one summary:

```
Plan: 42 to add, 0 to change, 0 to destroy.
```

Their plan differs, so the answer is `no`. Next they download the file again, overwriting the old copy, and rerun both `terraform init` and `terraform apply`. If the new plan matches, they approve it. If it still shows other numbers, they contact their Anthropic account team.